**How the Claude API reports a failed bucket verification check**

When a bucket registered as External Storage fails a check during verification, the Claude API's beta gives three pieces of information about that check. The `check` field names it, the `message` string explains in plain words what failed and how to fix it, and the `role` field identifies the part of the access grant involved. Together these fields make up the `BetaExternalStorageFailedCheck` object, and each such object covers a single failed check.